**Q: I made our IT lead an Admin in Claude Enterprise so she could watch billing and adjust caps, but I'm told that's not enough. Isn't Admin the top role?**

It isn't. Claude Enterprise has three admin roles: Admin, Owner and Primary Owner. An Admin can manage members, for example by inviting them, but can't handle billing. Editing caps and viewing billing both require Owner or above, so among the built-in roles your IT lead needs Owner. An Owner can take every admin action except granting or removing the Primary Owner role. The Primary Owner can take all of these actions, including that one.